**Editing a status update: before and after**

An engineer drafted this line for a weekly report on a Claude API chat feature:

> "Latency fixed. Replies now take 4 s, down from the 7 s we logged in March. Shipping."

Measured against the ground rules of `/claude-api latency-optimize`, the claude-api skill's workflow for cutting time per completed task, the draft has three gaps. The figures here are illustrative.

**The baseline is stale.** Latency on the Claude API moves with traffic load and time of day, so part of the drop from 7 s may have nothing to do with the change. The old and new setups have to be timed next to each other in a single run, using identical tasks and one client.

**Quality is missing.** "Fixed" claims a win, and a win needs the project's eval (its test of answer quality) to show that quality held on this workload, together with a measured fall in the wait. This project has no eval, so the change is a proposal and the timings must say "quality not checked".

**Cost is missing.** Seconds, quality and cost are reported together. Some of this speedup came from paying more, so the update must also show what the changes that add no cost achieve without it.

After a fresh side-by-side run, the line became:

> "Proposal, quality not checked. Same run, tasks and client: current setup 5.6 s at $0.010 per task; changes that add no cost 4.9 s at $0.010; with the paid option 4.0 s at $0.016. An eval is needed before any of this counts as a win."